**Comparison: how Boris Cherny and Niklas Gustavsson each left the IDE**

Office Hours with Boris Cherny is a series of conversations between the Creator of Claude Code at Anthropic and technical leaders, on subjects ranging from building with Claude Code to organization design and changing workflows. In the Spotify installment, both Cherny and Niklas Gustavsson, Spotify's Chief Architect and VP of Engineering, described giving up the IDE, the integrated development environment in which programmers edit code.

| | Boris Cherny | Niklas Gustavsson |
|---|---|---|
| Before | The model wrote maybe 70% or 80% of the code, depending on the model, and he did the last-mile edits in an IDE. | The model was a "smart autocomplete." |
| Expectation | As Gustavsson remembers it, he said around the previous September that no one would be using an IDE at the end of the year. | He thought privately, "that's crazy," and saw two years as more plausible. |
| What changed | The biggest thing was not having to edit code anymore. | With Opus 4.5, in November/December, he could say roughly what he wanted and hand over real problems without much prompt engineering. |

Gustavsson hedged slightly, calling Opus 4.5 "probably" the real breakthrough for his own coding. About the outcome he was definite: two months after hearing the prediction he had stopped using an IDE, and he had not seen such a change in 30 years.

What replaced the IDE for Gustavsson is a terminal setup he calls "fairly vanilla." He runs Claude Code in Max sessions, usually with agents working in the background, and keeps between 5 and 10 tabs open. Panes give him a terminal for things like diffs, so Claude sessions and matching terminals form a matrix over a set of work trees.